Long family records fill the cached prompt of a genealogy site's biography writer, which runs overnight on `claude-opus-5-5` with no one waiting. The owner would rather see a retry on a second model fail than learn later that it quietly cost the full amount.

The `strict` redemption mode of fallback credit fits. Fallback credit is a Claude API beta in which a refusal's token spares the retry from paying to cache the conversation again. Under `strict`:

* A failed token check returns a 400 error, and nothing is billed.
* Unavailable redemption returns a 529 error.
* A token that must continue the refused response, sent on a retry that doesn't, returns 400.
* A continued response whose token fails returns 400.

The job needs handlers for both status codes. Reasons `reprice_unavailable` and `not_enabled` can still appear in `strict`, on requests served with no credit.